**Question:** I'm new to tool use with Claude. Someone mentioned giving Claude "a tool that finds tools." What is that, and how does it play out in a conversation?

**Answer:** That describes a meta-tool, a tool whose job is to discover other tools on demand. The Claude Cookbook's Python recipe "Tool search with embeddings" (November 24, 2025), which uses `claude-sonnet-5-5`, names it `tool_search`. The flow has three steps. When Claude needs a capability that it doesn't have, it calls `tool_search` with a natural-language description such as "currency conversion". It receives the matching tools in the result of that call. It can then use those newly discovered tools immediately. The pattern is client-side: your own code handles the `tool_search` call and uses semantic embeddings to pick the tools that match.